**Input and output split for a 1,000-agreement job**

*I need line items, not just totals. How does Anthropic break down the cost of summarizing subleases?*

Anthropic's legal summarization guide prices a batch of 1,000 sublease agreements, each 300,000 characters long:

| | Claude Opus 5.5 | Claude Haiku 5.5 |
| --- | --- | --- |
| Input | $432.00 USD | $54.00 USD |
| Output | $124.00 USD | $7.75 USD |
| Total | $556.00 USD | $61.75 USD |

The Claude Haiku 5.5 column reflects its long-prompt prices, which apply to prompts over 100,000 tokens, as each of these is. Treat the line items as estimates. Output length changes from one document to another and between runs, so what you pay might not match.